Claude Fable 5.2 and Claude Opus 5.6 share a comparative latency rating of Moderate. Claude Sonnet 5.6 is rated Fast, and Claude Haiku 5.5 is rated Fastest. These labels rank models relative to the current Claude lineup. The latency that a request actually sees depends on the length of the prompt, the length of the output, and the thinking effort.